Connecting an Identity Provider to a Claude Team, Enterprise or Console organization and making single sign-on compulsory are separate steps. For the second step, an administrator opens the Organization and access page and looks under Authentication. Before deciding, they should review what happens to existing users when SSO is enabled, since people without a correct assignment to the Anthropic app in the provider may lose the ability to log in. The controls there are "Require SSO for Claude" and "Require SSO for Console," which can be switched on individually or together.